**Q: Does it matter how I switch effort partway through a long Claude Fable 5.2 conversation? I've just been sending a different `effort` on the next call.**

It matters for the prompt cache. Setting a new top-level `effort` value on the next request changes the level, but it can invalidate the cached messages.

The cache-preserving route is per-message effort, a beta feature enabled with this header value:

```text
mid-conversation-output-config-2026-07-01
```

With per-message effort, you change levels inside the conversation and keep the prompt cache. Check that your platform offers it, because availability varies. Where it isn't available, your current approach with the top-level value is the fallback.